Owkin is a plugin listed in the Claude marketplace at claude.com/marketplace/plugins/owkin. It lets users interact with AI agents built for biology. The company behind it, also called Owkin, says in its listing that it builds AI agents for biology with two aims: to accelerate drug discovery and to de-risk clinical trials. Both aims are Owkin's own description of its work.